**What does a Claude risk-scoring function hand back to my pipeline, and what do I wire it to?**

Take `assess_risk_level`, Anthropic's Python example for the Claude API, which accepts a message and the unsafe categories. It asks `claude-haiku-4-5-20251001` for a JSON object and extracts three values:

```python
risk_level = assessment["risk_level"]
violated_categories = assessment["categories"]
explanation = assessment.get("explanation")
```

Here `assessment` is the parsed JSON. The level runs from 0 (no risk) through 1 (low) and 2 (medium) to 3 (high), and the explanation is optional, requested only when the level is above 0. A larger system can act on the level in two ways: filtering content automatically, or flagging comments for human review. One option is to block high-risk queries outright and send users with many medium-risk queries to a reviewer.